Who sets the beta header for cron-scheduled agents depends on how the Claude API is reached. With curl, the developer writes `anthropic-beta: managed-agents-2026-04-01` into the request by hand, because scheduled deployments in Claude Managed Agents are a beta feature that requires it. With the SDK, there is nothing to add: the header is attached automatically for every method under `client.beta.deployments.*` and `client.beta.deployment_runs.*`, which are the calls that belong to this feature.